**Q: I'm new to admin work on our Claude Console org and a bit nervous about clicking things. If I switch on the Compliance API, is there a waiting period before it's active? And I assume audit logging is a separate setting I'd enable afterward?**

There is no waiting period, and audit logging doesn't need a second step. When an admin turns on the Compliance API in Claude Console, the change takes effect right away, and the same action also turns on audit logging. This self-serve switch, found on the Compliance page, is available to admins of eligible standalone Claude API and Claude Platform on AWS organizations, according to Anthropic's changelog. So expect two things from that one click: the Compliance API becomes active immediately, and audit logging comes on with it.